# Worked example: whose Claude Academy enrollment is it?

An administrator at a Claude Enterprise organization calls the Admin API's `GET /v1/organizations/academy/enrollments` with no parameters, which is valid because none is required. The endpoint lists enrollments that meet two conditions: the person is a current member, and the enrollment counts toward the organization. Four members show how the second condition is decided.

**Sam** enrolled on Claude Academy while signed in to the organization. The enrollment counts toward whichever organization or personal account was signed in at that moment, so Sam's record is listed.

**Ines** enrolled while signed in to her personal account, so the record counted there and wasn't listed. She later moved it to the organization, and it now counts toward the organization. Her `created_at` still shows when she first enrolled. The move is one of the events considered for `updated_at`, which takes the latest of the move, the original recording, and the last status or badge change.

**Kofi** took a course on Skilljar, the former course site, and brought it over. What matters is where he was signed in when he first brought courses over, which was the organization. His record is listed with Skilljar's date as `created_at`. Because one of those courses counts toward the organization, courses that arrive from Skilljar later can count as well.

**Mei** enrolled under the organization and then deleted her Claude Academy data. That deletes the enrollment, just as deleting her Claude account would.

When a member has both enrolled on Claude Academy and brought the same course from Skilljar, the earlier of the two actions determines where the enrollment counts.